**Turning "Moderate" into a timeout**

How many seconds is "Moderate"? A developer building an in-store paint-color advisor needs a number for the loading spinner and the request timeout, and that word is what the specifications give for Claude Opus 5.6.

The word does not convert to seconds. Claude latency ratings are comparative: they place a model relative to the current lineup. Claude Opus 5.6 and Claude Fable 5.2 are rated Moderate, Claude Sonnet 5.6 is Fast, and Claude Haiku 5.5 is Fastest. Actual latency depends on prompt length, output length and thinking effort.

The practical route is to measure `claude-opus-5-6` with the advisor's real prompts and set the timeout from those timings. If responses arrive too slowly, the same three factors are the things to adjust: trim the prompt, ask for shorter answers, or change the effort parameter, which defaults to `medium` for this model on the Claude API.